Before launching a language-tutoring app, a solo founder needs a cost forecast for investors. He has copied rates from an old blog post into his spreadsheet and is unsure whether they match the Claude models he is testing.

Claude models are priced per token, and Anthropic's Pricing page lists the current per-token pricing for every Claude model: https://platform.claude.com/docs/en/about-claude/pricing. He should replace the copied numbers with the rates listed there for each model he is considering.

To price his test runs, he can follow the method Anthropic used for its Claude Sonnet 5 issue-triage measurements: take token counts from the responses' usage fields and apply the model's list prices. If he uses prompt caching, the price of a cache read differs by model, so one figure cannot cover them all. When choosing between models, the comparison to make is cost per completed task.